**How can I see which encryption keys and storage buckets my Google Cloud project uses for Claude?**

Call the beta Claude API endpoint named "Get Google-Managed Project Data Controls". It is a GET request, and the path includes your Google Cloud project's number:

```
GET /v1/organizations/providers/google/projects/{project_number}/data_controls
```

What comes back is the project's encryption keys and storage buckets for Claude on Google Cloud's Agent Platform. The response also reports the status of each region, so a single call shows both the keys and buckets and where every region stands. Put your project's number in place of `{project_number}` when you build the URL.